Send the Activity Feed a made-up paging value like `activity_invalid123`, and the Claude Platform Compliance API answers `Invalid activity_id format: 'activity_invalid123'`, since the value is not an issued cursor and not a well-formed activity ID. An undecodable value on the chat or chat message endpoints draws a message such as `Invalid pagination cursor for 'after_id'` instead. Both are 400 `invalid_request_error` responses. To avoid them, fill `after_id` or `before_id` with a copied `first_id` or `last_id`, treat it as opaque, and do not derive it from object IDs.